A 3D-printing troubleshooting agent is about to move from a locked-down cloud setup to the company's own hardware. Until now it stayed on a few printer-maker sites without any tool-level rules, and the developer expects the office firewall to keep things that way.

It will not. In Claude Managed Agents (beta), `web_search` and `web_fetch` run on Anthropic's servers, so a self-hosted sandbox places no limit on them, and neither does an `unrestricted` environment. The earlier restraint came from the `limited` environment, the only type whose `allowed_hosts` list also restricts the web tools. The portable fix is to set `allowed_domains` on each of the two tools: the sites the agent needs on `web_fetch`, and the sites you want results from on `web_search`. Both tools should carry that list in every type of environment, `limited` ones included.